**Am I right that in the litigation-legal plugin a demand letter doesn't automatically count as a matter, and that's why it gets its own folder?**

Yes. Anthropic's Litigation Counsel Plugin (claude-for-legal repository) uses separate folders because each type of item follows a distinct workflow. Matters, kept in `matters/`, are tracked in the portfolio. Outbound demands in `demand-letters/` and incoming items in `inbound/` may or may not rise to a matter. Status drafts for outside counsel in `oc-status/` are periodic artifacts. When items turn out to be related, two things tie them together: the `related_matters` field and cross-links in a matter's `matter.md` file.